**The "context plus example" pattern for corner cases**

Corner case handling in a Claude prompt has two parts: a line of context that highlights what Claude should watch for, and then an example. A corner case is a tricky input that the general instructions may not cover well. In a prompt that classifies tweets as positive or negative, the pattern looks like this for sarcasm:

```
Be especially careful with tweets that contain sarcasm.
For example:
<sample_input>
Oh yeah, I really needed a flight delay tonight! Excellent!
</sample_input>
<ideal_output>
Negative
</ideal_output>
```